A static-site publishing tool lets Claude prepare releases from the shell. One day a single reply holds three command requests: make a folder, move into it, and copy files. The tool's author had been running such requests simultaneously in separate shells and replying once per command, and the files landed in the wrong place.

Claude can return several `tool_use` blocks in one response when using the Claude API bash tool, each naming a command for the application to execute. The application should run them in order, in the same bash session. That way the folder and working directory from earlier commands are in place for later ones. All of the results, each a `tool_result` block holding a command's output, then go back together in one `user` message.